Personalized answer length and tone, policy-aware responses and sophisticated conversation analysis are capabilities that Intercom, maker of the Claude-powered agent Fin, unlocked through working with Anthropic, according to Anthropic's case study on the company. The same collaboration helped Intercom optimize its implementation. Very good solutions engineers who shared important expertise were what made the partnership excellent, in the view of Intercom Staff Machine Learning Scientist Pedro Tabacof.